**Background loop rewriting a token file in GitHub Actions feels clunky. Alternative?**

Give the Anthropic SDK a token provider. With Workload Identity Federation (WIF), the SDK needs a current GitHub OIDC token whenever it exchanges one for a Claude API access token. The file approach meets that need by keeping the file named in `ANTHROPIC_IDENTITY_TOKEN_FILE` up to date. A token provider replaces the file path: it calls `ACTIONS_ID_TOKEN_REQUEST_URL` directly, and that endpoint stays valid for the entire GitHub Actions job.

Java is the exception, because this option is not available there. A long-running Java job keeps using the file and reruns the fetch step periodically or in a background loop, since GitHub's tokens expire roughly 5 minutes after issuance.